**The interview debrief prompt for Claude Cowork**

The suggested debrief prompt tells Claude Cowork what the brief should cover and what to leave alone:

```
Synthesize the interviewer scorecards into the debrief brief: where the panel converged, where they split, which signals are strong versus anecdotal, which competencies weren't covered, and the three questions to resolve in the debrief. Do not recommend hire or no-hire; that decision belongs to the panel.
```

The closing instruction is there because Claude does not make hiring decisions. The brief organizes the evidence so that the people in the room can decide.